**Inputs and results of browser toolset members**

When Claude uses the browser use tool through the Python or TypeScript SDK, something has to operate the browser. That component is the driver. To write your own, subclass `BetaAbstractBrowserToolset20260801`, which is in beta in both SDKs. Give it a browser state report and member methods, one for each action, and let those methods hand the work to a backend: your wrapper around a browser automation library such as Playwright.

All members share a calling shape. The first argument is a `BetaToolsetCallContext` and the second is an input object typed for that action. In TypeScript they are `protected override async` methods, and `left_click` keeps its underscore. The members differ in what they return.

*`navigate` returns page details.* Its `BetaBrowserNavigateInput` holds `url` and `tab_id`. The `url` is `"back"`, `"forward"`, `"reload"`, or an address that your URL policy, the function that screens `navigate` URLs, accepted. The address is not rewritten, so a scheme may be missing, and the backend should add `https://` just as the policy does. The result is a `BetaBrowserNavigateResult` with `url`, `status`, and `title`.

*`screenshot` returns an image.* Given a `BetaBrowserScreenshotInput` with `tab_id`, it produces a `BetaScreenshotResult` of base64 data. Python spells the type field `media_type`, and TypeScript spells it `mediaType`.

*`left_click` returns nothing.* It reads `target` and `tab_id` from a `BetaBrowserLeftClickInput`, and the result that Claude reads is "Clicked."

```typescript
protected override async navigate(
  ctx: BetaToolsetCallContext,
  input: BetaBrowserNavigateInput
): Promise<BetaBrowserNavigateResult> {
  const page = await this.backend.goto(input.url, input.tab_id);
  return { url: page.url, status: page.status, title: page.title };
}

protected override async screenshot(
  ctx: BetaToolsetCallContext,
  input: BetaBrowserScreenshotInput
): Promise<BetaScreenshotResult> {
  return { data: await this.backend.pngBase64(input.tab_id), mediaType: "image/png" };
}
```